**`CLAUDE_CONFIG_DIR` and `XDG_CONFIG_HOME` in Claude Code**

`CLAUDE_CONFIG_DIR` and `XDG_CONFIG_HOME` both relate to Claude Code's configuration directory, and each was the subject of a June 2025 release. Version 1.0.6, released on June 2, 2025, made Claude Code respect `CLAUDE_CONFIG_DIR` everywhere. Version 1.0.28, released on June 24, 2025, added `XDG_CONFIG_HOME` support to the configuration directory.